The `onboarding` skill in Claude for Manufacturing scripts a disclosure to go with its request for labor and burden rates. Claude says the question is sensitive and that it will save the values in the plant profile, so quotes and the morning report can use them without asking again. It warns that "Anyone at the plant who can see this plugin's memory can read that profile", and adds that the numbers never go on a customer quote. Finally, it offers an alternative: the IT team can set the rates as environment variables to keep them out of the profile entirely.